For the keyword side of its hybrid search, the Claude Cookbook's contextual retrieval guide of September 13, 2024 needed a ranker that is effective at scoring keyword relevance. It chose a probabilistic method that goes beyond TF-IDF by adjusting for how long a document is and for the saturation of terms. That method, common in production search engines and included in Elasticsearch, which the guide's Python code runs against, is BM25.